**Q: I found a CONTRIBUTING.md in Anthropic's claude-for-legal repo. What is it for, and who should read it?**

CONTRIBUTING.md in the GitHub repository anthropics/claude-for-legal is a short set of notes for anyone writing or editing a Claude for Legal plugin. Claude for Legal is Anthropic's collection of reference agents, skills and data connectors for legal workflows. The file is deliberately brief and says of itself that it covers "the design principles that matter most for the quality of the output, not a style guide." Besides its central principle about how skills and shared guardrails should divide the work, it includes a step to take before a first pull request (signing the CLA) and a few workflow notes on versioning and validation.